**Publishing option: "Requires review"**

"Requires review" is one of the three Publishing options for skills and plugins in a Claude Team or Enterprise organization. Users can submit items to the organization library, but an owner must approve each one before it is published, and every later version passes through the same review. The submitter proposes how the item is offered, and the owner accepts or changes that proposal when approving.